Requesting US-only inference from the Claude API depends first on the model version. Claude 4.6 and later models allow it at 1.1 times the token prices, and they route globally at standard pricing when nothing is specified. The setting is the `inference_geo` parameter, with the value `"us"`. An earlier model such as Claude Haiku 4.5 never carries the surcharge, and it rejects any request containing `inference_geo` with a 400 error, so the parameter has to be left out for it.